A developer running a tenant-inquiry chatbot for a property manager learns that its Claude model has an end date. Her plan is to swap the model name the night before and see what happens.

Anthropic recommends a different order for a deprecated model, meaning one that still works but is headed for retirement. All usage should move to the recommended replacement, or to another active model, before the retirement date, because requests fail once the model is retired. The code should be updated as soon as possible, and the application tested thoroughly on the new model well ahead of the date.

For the chatbot, she can run typical tenant questions through the replacement early to measure its performance on her tasks, then switch every caller. Anthropic's migration guides give specific instructions for the latest Claude models, and the support team helps with migration questions.